A project manager asks Claude to summarize what was said in yesterday's Teams call, and Claude cannot reach the transcript even though admin consent was granted weeks ago. The Microsoft 365 connector for Claude does request OnlineMeetings.Read and OnlineMeetingTranscript.Read.All. Those permissions are not enough, because by default Microsoft blocks apps from Teams meeting transcripts whatever permissions they hold.

A Teams admin has to change a setting in the Teams admin center:

1. Go to Meetings > Meeting settings.
2. Under Transcript API access, turn on Microsoft Graph access.
3. To show who said what, select "Configure" and turn on Include speaker attribution.

The third step matters to the project manager, who wants action items by person. Speaker attribution is a separate switch and is off by default too, so enabling transcript access alone does not include it.